Three problems out of 20 drew a consultation with no special prompting, and four did once the suggested coding system prompt was added. Those counts come from single attempts on SWE-bench Pro problems on September 24, 2026, where Claude Sonnet 5.5 could turn to Claude Opus 5.5 as a second model. The attempts that consulted were the ones with the most turns. The configuration was `xhigh` effort with the advisor tool.